A nurse named Abdullahi Moyo is studying for a certification and cannot see why a positive screening result does not mean a patient probably has the condition. Search results give him the same formula again and again, and he still loses the thread midway.

Claude Opus 5.5 approaches this differently from a reference page. Before explaining anything, it works out what Abdullahi already knows. It puts diagnostic questions to him, for instance asking for the chance that someone is ill after a positive result on a 99% accurate test for a disease affecting 1 in 1,000 people. His answer reveals the exact point where his reasoning breaks, and Claude builds its explanation outward from that gap. He gets the most from it by answering the questions honestly and saying which parts land and which do not.